**Handling a redirection URI that is not trusted**

Faced with a redirection URI it does not trust, an authorization server in a Model Context Protocol (MCP) flow has a permitted option: tell the user and leave the decision to them (a MAY). Sending the user agent onward automatically SHOULD be reserved for trusted URIs. Version 2026-07-28 of the MCP specification also makes precautions against redirects to untrusted URIs mandatory (a MUST). The suggestions that servers follow for those precautions are laid out in OAuth 2.1 Section 7.12.2.